**Q: `drawImage` fails in camera mode. Why?**

In Zoom Apps SDK camera mode, `drawImage` fails when CEF is not ready. That is the cause given by the "Common Issues" troubleshooting page of the Zoom plugin, which sits in the `zoom-apps-sdk` skill in Anthropic's knowledge-work-plugins GitHub repository. The recommended solution is to add a retry with exponential backoff: when `drawImage` fails, the app waits and tries again, multiplying the wait after each failed attempt so that CEF has time to become ready. The troubleshooting page refers readers to the camera-mode example for this pattern.